**Why "help with docs" is too vague for an Agent Skill**

Someone handed the instruction "your job is to help with docs" has no idea what task to perform, and such phrasing gives Claude no more to go on. The fix for skill authors in Claude Code is to state two things outright: what the skill does, and when Claude should use it. Both answers belong in the `description` field of the skill's SKILL.md frontmatter, written in explicit terms.